**The Customer Support plugin and its data sources**

Anthropic publishes a Customer Support plugin in its knowledge-work-plugins repository on GitHub. The plugin is designed primarily for Cowork, Anthropic's agentic desktop application, and it also works in Claude Code. It handles ticket triage, escalation management, response drafting, customer research and knowledge base (KB) authoring for support teams.

The plugin ships with a set of included MCP connections, which link Claude to outside tools such as Slack for chat and Microsoft 365 for email and cloud storage. With these included connections it works out of the box. For the richest experience, however, users connect additional data sources, and they do so through their Claude settings.

The plugin's configuration guidance names four such sources: a support platform, a knowledge base, a project tracker and a CRM. Each refers to a system that the team adds. The support platform is the team's ticketing system, and adding it gives the plugin ticket history and customer context. The CRM, once added, supplies account details and contact information.

These two sources answer different questions. Ticket history from the support platform shows what a customer has reported before, while the CRM shows the details of the account and how to reach the people on it. The remaining two sources, the knowledge base and the project tracker, are likewise connected through Claude settings.